When a prompt asks Claude to extract JSON through a custom tool, it can set the input apart with XML-style tags and finish with a sentence that names the tool to call. For named entity recognition in Python, with the passage stored in `text` and a tool called `print_entities`, the prompt looks like this:

```python
query = f"""
<document>
{text}
</document>
Use the print_entities tool.
"""
```

This layout comes from the April 2024 Claude Cookbook recipe on JSON extraction with tool use, whose summarization example does the same with `<article>` tags and "Use the `print_summary` tool."